**The In-chat UI filter in Claude for iOS and Android**

**In-chat UI** is the option that narrows the Connectors directory to interactive connectors, the ones that display a service's app inside a Claude conversation. To reach it in Claude for iOS and Android, select **+** in the message box, select **Connectors**, and then select **+** at the top of the page to open the directory. If a menu opens at that point, select **Browse connectors**. Inside the directory, open the sort and filter menu and select **In-chat UI**. A connector's row can also carry an **Interactive** label.